A test attestation in Security posture has a real effect: it can alter the control's result for as long as it stays in place. Pick a control with no existing attestation and a result nobody depends on, ask an unlisted person with the ability to attest to record one, and have them clear it afterward. Allow time for the two activities to show up in the Compliance API Activity Feed. This procedure exercises the allowlist rule, which alerts on attestation editors outside your approved list.